**Q: I'm writing a thin HTTP wrapper for Claude Platform on AWS with no SDK. What does a request need: URL shape, auth, betas?**

Build the URL from the regional base host plus a Claude API path:

```
aws-external-anthropic.{region}.api.aws/v1/{endpoint}
```

The API surface is the Claude API, so paths take the form `/v1/{endpoint}`. Don't borrow the `/anthropic/v1/messages` path, which belongs to Amazon Bedrock's `bedrock-mantle` offering.

For authentication you have two choices: sign requests with AWS IAM (SigV4), or use a Claude Platform on AWS API key. Beta features pass through when you send `anthropic-beta` headers, although some feature limitations apply on this platform.